Retrying a backup load that ended in an error works differently on the two deployment types of self-hosted Claude Managed Agents, though both begin with fixing the cause. On Docker Compose, rerun the same load command, which first executes `DROP DATABASE IF EXISTS ${POSTGRES_DB}_restored`. On Kubernetes, the second database has to be removed by hand before the create and load steps are repeated, using `DROP DATABASE <database>_restored;`.